Japanese legal research can span statutes, case law, books and guidelines. Cross-searching material of those kinds, and working autonomously through complex research and tasks, is the job described for a plugin that Bengo4.com developed and that appears on the Claude marketplace. The four categories are given as examples of the information sources it covers. The plugin is Legal Brain Agent (「LegalBrain エージェント」).